The Linear × Claude Managed Agents bridge needs both an agent ID and an environment ID, read from a `claude-lock.json` file next to `package.json`. Three situations break this. The command `ant apply agents environments` may never have been run there. It may have been run elsewhere, which puts the lockfile in that other directory. Or it may have halted midway and recorded only one ID. Rerunning the command from the bridge's own directory, and reading its error if one appears, is the remedy whenever the bridge reports `FATAL: no agent or environment ID`.